**Q: The StackHawk HawkScan plugin for Claude Code only runs scans through Docker, right? And I still write the config by hand?**

Neither belief matches the plugin's listing in the Claude marketplace. For running HawkScan scans, the listing names two routes: the CLI (command-line interface) or Docker. Docker is one option, and the command line is the other. As for configuration, the listing says the plugin generates stackhawk.yml configs, so producing that file is one of the jobs it takes on. Both capabilities belong to the plugin's stated purpose, which is to configure, run, and interpret HawkScan DAST (dynamic application security testing) results inside Claude Code.